**Design note: wiring a Node.js service that calls Claude**

Our service calls the Claude API through the Anthropic TypeScript SDK (`@anthropic-ai/sdk`) on Node.js 22, and its outbound traffic goes through an HTTP proxy. Three decisions shape the client setup.

*Logs.* The service already uses winston. The SDK's default destination is `globalThis.console`, which would bypass that setup, so we pass our winston instance in the `logger` client option. Winston is on the list of supported libraries, alongside pino, bunyan, consola, signale and @std/log, and most other logging libraries are supported too.

*Traces.* We want per-request visibility in our observability platform. The service registers an OpenTelemetry tracer provider, and with a provider registered the SDK emits a span for every request that it sends. Those spans are what we forward to the platform.

*Proxy.* Proxy settings go in `fetchOptions`, an object of custom `fetch` options that leaves the `fetch` function itself in place. The proxy option differs by runtime. On Node.js it is a `dispatcher`, built with the `ProxyAgent` class from the `undici` package. We pin major version 7 with `npm install undici@7`, because on Node.js 22 and 24 the `ProxyAgent` of `undici` 8 doesn't work with the built-in `fetch` that the SDK relies on.

```typescript
import * as undici from "undici";

const client = new Anthropic({
  logger, // the service's winston instance
  fetchOptions: {
    dispatcher: new undici.ProxyAgent("http://localhost:8888")
  }
});
```

`fetchOptions` is set on the client here so that it covers all calls. It can also be supplied when making a single request, and request-specific options then override the client's.